Help desk staff at a bank's software division see a cluster of reports from developers on Claude Code v2.1.275: every request fails with a `400` such as `Input tag 'advisor_20260301'`, though none of them use the advisor. In a gradual rollout on that version, requests carry an advisor tool entry even with the advisor off. The entry is a declaration with no conversation content. The Anthropic API accepts it, and an LLM gateway (the company's proxy to the provider) that forwards request body fields unchanged is unaffected, but a gateway or upstream that validates tool types rejects the whole request.

Updating to v2.1.276 or later fixes it: those versions don't send the entry behind an `ANTHROPIC_BASE_URL` gateway unless the advisor is on. Anyone staying on v2.1.275 removes the entry with:

```bash
export CLAUDE_CODE_DISABLE_ADVISOR_TOOL=1
```